When several instances of a Zoom integration run at once, only one should repair stale meeting state. The Zoom plugin in anthropics/knowledge-work-plugins shows leader election through a distributed lock in its reference "Distributed Meeting Creation and Event Processing with Fallbacks". An instance that fails to acquire the lock returns without doing the work, as this helper shows:

```ts
export async function withLock(lock: { acquire: (k: string, ttlMs: number) => Promise<boolean>; release: (k: string) => Promise<void> }, key: string, fn: () => Promise<void>) {
  const got = await lock.acquire(key, 10_000);
  if (!got) return;
  try {
    await fn();
  } finally {
    await lock.release(key);
  }
}
```

The example scheduler that calls this helper with `deps.lock` and the key `'zoom:reconcile:leader'` is `reconcileLaggingMeetings`.